Built-in tools change location in a migration from the Claude Agent SDK to Claude Managed Agents (beta). Under the SDK they act on your own filesystem from within your process. Under Managed Agents they act on `/workspace`, inside the sandbox that belongs to the session. One entry in the agent's tools turns them on there, shown in Python:

```python
tools=[{"type": "agent_toolset_20260401"}]
```